**Q: What's the right way to get log messages out of a local Python MCP server?**

Use Python's `logging` module instead of `print()`. A local server started with the MCP Python SDK's `mcp.run()` runs over stdio (standard input and output), where standard output is reserved for MCP messages to the app, such as Claude Code. The `logging` module writes each line right away to standard error, a separate output that apps can show you as the server's log.

```python
import logging

logger = logging.getLogger(__name__)

# Inside a tool:
logger.info("Searching rooms")  # goes to standard error right away
```

Create the logger once with `logging.getLogger(__name__)` and call it from your tools. A `print("Searching rooms")` line in the same spot doesn't show up while the server runs.